To judge how a binder design session in Claude Code is going, a reader of the transcript can ask four questions. Were the controls screened ahead of the candidate designs? When the structure-prediction programs disagreed, did Claude notice, and how did it respond? Did the validation checks alter which candidates were selected, or did they appear only as a write-up at the end? Were the output files saved early? Reading along is optional, since the user may come back later instead. These questions make up step 4 of Route A, the route on a GPU machine the user controls, in the Binder Gauntlet guide in anthropics/life-sciences.